**`.wfm` files in imports from Claude for Government Web**

Uploaded files whose names end in `.wfm` are left out of imports from Claude for Government Web into Claude Desktop. Claude for Government release 2026.11.05.1 made this change because a network filter may block such files. Chats and projects that held them still import, only without the `.wfm` files.